**Avoiding broken sandboxes and a refused chart on GKE**

A cluster upgrade can break the sandboxes of self-hosted Claude Managed Agents on Google Kubernetes Engine (GKE), so hold such upgrades while the cluster or sandbox chart is still on `v1alpha1` and has yet to move to `v1beta1`. A second hazard when installing 0.20.0 appears on GKE 1.36.3-gke.1767000 and later, where the sandbox chart may reject your Helm client. The affected range is Helm 4.0.0 through 4.1.0; avoid it by choosing Helm 3 or a version from 4.1.1 onward.